Two oddities turn up in a sports league's chat-style viewer for cloud Claude sessions: many bubbles have no sender avatar, and one bubble has nothing to show. Two message fields in the Compliance API's remote session transcript (Claude Enterprise only) can account for them.

`sent_by_user_id` identifies who sent a user message, but only on agent-owned sessions and only when a sender can be attributed. Everywhere else it is `null`, and that includes every assistant message. The viewer should treat a missing sender as normal and fall back to a generic icon.

`content_unavailable` covers the empty bubble. When it is `true`, the API could not return the message's content at all, for example because the content exceeds size bounds. A placeholder such as "content unavailable" tells readers that a message exists at that point, which a hidden or blank bubble would not.